**What could leak from a sandbox with open networking?**

*We drop some files and a service credential into the sandbox, then have the agent research things on the web. My teammate says that combination is risky. What exactly is the worry?*

There are two, and they compound. In a Claude Managed Agents (beta) cloud sandbox with `unrestricted` networking, whatever sits in the sandbox is able to leave it: files, tool outputs, and any credentials or secrets you placed there.

The second worry is prompt injection, meaning instructions embedded in content the agent reads. Webpages, API responses and similar fetched material can carry such instructions and redirect the agent's next steps. In your setup, a page read during research could steer an agent that has access to your files and credential and can reach nearly any host.